# Decision guide: orchestrator team or single frontier agent?

Managed Agents (beta `managed-agents-2026-04-01`) supports two ways to run web research. One frontier agent can hold `web_search` and `web_fetch` itself, or a frontier orchestrator can plan while cheap workers read. The Claude Cookbook notebook on the pattern defaults to `claude-fable-5-1` as the frontier model and `claude-sonnet-5-5` as the worker. Four questions help with the choice.

**What kind of question is it?** Coverage questions favor the team. They list many facts, each to be verified against an authoritative source, so nobody can answer from memory and only the billing rate and parallelism of the reading remain open. Discovery questions, in the style of benchmarks like BrowseComp, hide one answer in a big search space. They reward a frontier model's search intuition more, and the team's lead shrinks.

**Can the bulky material stay out of the planner's context?** The savings depend on it. The orchestrator sends short delegation messages and gets distilled reports, while the megabytes of search results and fetched pages behind them remain with the workers.

**Is the comparison fair?** A solo baseline counts only when it meets the same verification standard as the team: two independent fetches per fact, with conflicts re-checked and flagged. The notebook, whose solo agent also runs on `claude-fable-5-1` by default, warns that a frontier model left to its own judgment reads a single source per fact. That run is cheap, but it delivers a lower-rigor product and is not the same work.

**Is spending bounded?** A team's fan-out is data-dependent, because the orchestrator chooses how many workers to spawn and the prompt fixes no ceiling. Give the session a `budget`, an enforced cap on the list cost of the whole team across every thread. If spawning ever ran away, the session would pause at the cap.